**Worked example: measuring a contract review pilot**

Suppose a company is choosing among three uses of AI described in Anthropic's Enterprise AI Transformation Guide. Legal departments automate contract review, draft standard documents and synthesize research from multiple sources. Marketing organizations apply AI to content creation, campaign optimization and cross-channel performance analysis. Customer support teams deploy intelligent chatbots while building AI-enhanced product features. This hypothetical company picks contract review and then selects measures from the guide's four kinds of metric.

*Adoption* tracks how many people use the tool and how often. The company counts daily active users, feature utilization rates and session frequency.

*Efficiency* records time saved and productivity improvements. One illustration in the guide fits directly: reducing contract review from 2 hours to 30 minutes, which would save 90 minutes per review. Had the company chosen support, the matching illustration would be agents handling 13.8% more inquiries per hour.

*Quality* confirms that outputs meet organizational standards. Example measures in the guide are 95% accuracy in data extraction, error rates below 5%, and first-pass approval rates for AI-generated content.

*Satisfaction* captures user experience and shows what needs improvement. The company gathers Net Promoter Scores (NPS), task difficulty ratings and reviewers' willingness to recommend the tool to colleagues.

For scheduling, the company follows the guide's observation that most successful pilots run 8-12 weeks, enough time to see meaningful patterns without losing momentum. It sets aside the first 2-3 weeks for onboarding and adjustment, looks for measurable time savings by week 4-6, and expects quality improvements and adoption patterns to be clear by week 8-10.